Something odd happens at a company that drafts grant proposals for nonprofits. One administrator cannot find **Request higher limits** on the Claude Console's **Rate limits** page and sees only **Contact sales**. Another sees the button, fills in the form, and gets an error on sending. Both signed in to Claude Platform on AWS with the Admin role, using different IAM principals.

Missing IAM actions can produce each symptom. This button goes through the AWS gateway, so the principal used to sign in needs two permissions besides the Admin role:

- `aws-external-anthropic:ListAccountRateLimitIncreaseRequests` makes the button visible. Lacking it, the page silently shows **Contact sales**.
- `aws-external-anthropic:CreateAccountRateLimitIncreaseRequest` allows submitting. Lacking it, the form fails with an error at sending.

Both are account-scoped and are granted with `"Resource": "*"`. Organizations with HIPAA readiness, Zero Data Retention, or customer-managed encryption keys turned on see these symptoms even with both actions.